**Schemes, ports, paths and fragments in an MCP resource identifier**

Leaving off the scheme breaks an MCP server identifier, so `mcp.example.com` is not allowed. Adding a fragment breaks it too, which rules out `https://mcp.example.com#fragment`. A bare host with a scheme works (`https://mcp.example.com`), as does a port (`https://mcp.example.com:8443`) or a path (`https://mcp.example.com/mcp`). The longer `https://mcp.example.com/server/mcp` is acceptable when that path is needed to single out one MCP server. In the 2026-07-28 Model Context Protocol authorization specification, the acceptable forms are examples of the canonical URI sent as `resource`.